**Sibling subdomains and Linked billing redirect URIs**

Sibling subdomains don't cover each other in the domain rules for Linked billing apps, part of the Claude Platform OAuth beta. An app's domain comes from its homepage and extends only to itself and its subdomains. A homepage on `app.example.com` therefore doesn't cover a redirect URI on `auth.example.com`. Setting the homepage on `example.com` in the Claude Console covers both hostnames. The redirect URI rule doesn't apply to organizations with invoiced billing.